Budget time for up to three extra image builds whenever you upgrade self-hosted Claude Managed Agents on Kubernetes, depending on what you customized. If files are copied in and out of sandboxes through the Files API, build and push `cma-filesync` from the new release's archive. If sandboxes run on an image that you maintain, rebuild and push it. If the deployment includes the egress gateway, push that gateway's image under a tag identical to the one on the release's other images.